**I'm on a Mac and I'd love for Claude Code to pull a dependency's Git repo into a subfolder like `vendor/lib` while staying sandboxed. Can that be allowed, and how deep can the folder go?**

Yes, through `sandbox.allowNewRepositories`, a Boolean setting that requires Claude Code v2.1.346 or later. When it is `true`, sandboxed commands on macOS may clone or create a Git repository in a new folder up to two levels inside your working directory. Both `lib` and `vendor/lib` qualify.

Paths beginning with a dot remain blocked even with the key on, so `.build/lib` won't work. The default is `false`, and the scope is user or managed settings, meaning `~/.claude/settings.json` or what your organization deploys. Enabling it weakens the sandbox.